# Command reference: `/claude-api managed-agents-onboard`

**Purpose.** This subcommand of the `claude-api` skill guides a developer through setting up an agent on Claude Managed Agents, Anthropic's hosted agent product.

## Forms

```
/claude-api managed-agents-onboard
/claude-api managed-agents-onboard https://...
/claude-api managed-agents-onboard deep-researcher
```

| Argument | Behavior |
|---|---|
| None | The onboarding interview runs. |
| A URL | The page that the URL names is used in place of the interview. |
| A quickstart name | Onboarding starts from the template of that name. |

## Valid quickstart names

A quickstart is a template bundled with the skill. The templates live in the `shared/managed-agents-quickstarts/` directory of the `claude-api` skill, and each accepted name is the stem of a file there, meaning the file name without its extension. `deep-researcher` is one such stem.

## What the interview asks first

The opening is one open prompt, not a questionnaire. The developer describes the agent in two respects: the work it should do, and the trigger that kicks it off, which may be a person, an event or a schedule. Configuration waits until that answer is complete. The agent config (tools, skills, model and system prompt) is drafted from the description, the environment comes next, and a live test session closes the flow. A session is one run of the agent.

## Relation to the Console

The Console quickstart for Claude Managed Agents moves through the same four beats of describe, agent, environment and session. It also shares the philosophy of "value before credentials", so a developer on either path reaches a runnable session design before being asked to authenticate.